# Decision guide: why a hotkey in a Claude Code mod does nothing

A Claude Code mod can draw buttons in a pane or in the band, the area above the prompt where each mod gets a row. When a button's hotkey has no effect, these four questions cover the causes.

**Is the drawing in the VS Code extension?** Mod buttons have no hotkeys there. Click the button, or press Enter on it once it has focus.

**Does the band show one dim row starting with `▸ plugin panel hidden`?** The band is collapsed, and while it is, neither a hotkey nor an `action` binding presses any button inside it. Collapsing happens when you press Ctrl+X then Ctrl+A, or whatever keys you bound in their place, and in fullscreen rendering also when you click the `[-]` on the band's first row. The band stays that way until you expand it or start Claude Code again. Press the keys that the row names (Ctrl+X then Ctrl+A by default), or click the row if you use fullscreen rendering.

**Does the pane or band have keyboard focus?** Without focus the hotkeys do nothing. Press Ctrl+X then Tab, or click the pane or band in fullscreen rendering. A mod author who wants a pane to be ready for keys as soon as it opens should open it from a command with `focus: true`.

**Do other mods draw rows in the band?** If one of their rows uses the same hotkey as yours, the key presses neither button in the terminal. Turn off the other row-drawing mods one at a time until the key works, which identifies the conflict. Then change your button's `hotkey`, or ask the other mod's author to change theirs.